Sandboxes and the service are the two parts of Claude Managed Agents that a customer can host. A sandbox is an isolated workspace, such as a container or a VM, in which an agent's tools run commands and work on files. The service covers three things: the API, the agent loop, and the storage that holds agents, sessions, and session history. Self-hosted sandboxes move the first part to the customer, and self-hosted Managed Agents moves both.